An 80% pass rate on conformance tests, six months to implement new protocol features, active issue tracking and management, and at least one stable release are requirements for the middle support level of Model Context Protocol (MCP) SDKs. That level is Tier 2, meant for established implementations working toward full protocol support. It was defined in SEP-1730, created on 2025-10-29, whose text is a historical record and does not reflect changes made to the protocol after finalization.